# Briefing: Production and Cost Inputs for Infor M3 Plants Using Claude for Manufacturing

**Subject.** What the Claude for Manufacturing plugin reads about production from Infor M3, an ERP (enterprise resource planning) system, and which related inputs have to come from elsewhere.

**Read directly from M3.** Work orders, which NetSuite stores as `workorder`, are fetched with `PMS100MI_SearchMO` and `PMS100MI_Get`. Operation standards and actuals come from `PMS100MI_LstOperations`, whose fields include `SetupTime`, `RunTime`, `UsedLaborSetupTime`, `UsedLaborRunTime` and `ScrappedQuantity`. `PMS100MI_LstMaterials` lists the materials on a work order.

**Filtering.** No M3 search may run unfiltered. Every pull is limited to the date window and to the facility and warehouses listed in the plant profile's `### ERP scope`. Facility and warehouse are M3's scoping units, as subsidiary and location are NetSuite's, and the signed-in user supplies company and division.

**Standard cost.** M3 does not provide it to the plugin, because `MMS200MI_GetItmPrice` is not among the calls the skills make. The order of substitutes is the last purchase price from `PPS200MI_LstLine`, followed by an export or a supplied cost. Whichever is used must carry a label showing its source, and zero is never an acceptable value.

**Engineering data.** Routings and BOMs (bills of materials) are not exposed by the M3 server, so the routing or BOM export stands in, the same treatment given to a NetSuite account without routings licensed. Part revision is absent from the item record; `### ERP scope` points to an item-ID suffix or the drawing.

**People.** M3's search output omits customer and supplier contacts, which come from documents or are asked for.